The `grant_required` code tells you that Anthropic's approval for customer-owned storage doesn't cover the workspace in your Admin API External Storage attach request (Enterprise Frontier Safeguards, beta). It comes in `error.details.error_code` with a 400 error, and nothing changes. Approval can apply to the whole organization or to chosen workspaces. First check that an Organization Admin has accepted the EFS and Enterprise Data Controls terms, then ask your Anthropic account team to have the workspace approved. Right after an approval the code can still appear, because approvals take a short while to reach the API, so send the request again.